**Q: What is the Sales command-center page in Claude for Manufacturing?**

It is the closing step of Chain 1, the plugin's quoting sequence, as the quote-build skill describes it. The page shows commercial performance for the period. It carries the intake record and the quote by reference, so it reads from what was actually sent to the customer and not from a separate summary. Claude produces it as an artifact that you place yourself, and nothing is written to a system. The customer-facing version of the page carries no margin line. The plugin keeps further detail in `shared/command-center.md`.